**The wait tool beside an unfinished server call**

The wait tool is part of async tools on the Claude Messages API: Claude calls it when it has nothing else to do or say until a result arrives, and the application normally leaves the call unanswered while the slow work runs. There is an exception. If the response also has a `server_tool_use` or `mcp_tool_use` block with no result, don't hold the wait call. The API runs that server tool or MCP connector call only when the next request arrives, so holding the wait would delay it.